Marcus administers Claude API access for a logistics company where three teams run separate applications. The analytics team launched a large overnight job, and the customer-chat team started seeing 429 errors even though its own traffic had not changed. Each team had planned as if it had an allowance of its own.

Claude API rate limits are set at the organization level. They are defined by usage tiers, the levels that determine an organization's spend limits and rate limits. The figures for requests per minute, input tokens per minute and output tokens per minute belong to the organization.

For planning, Marcus should look up the organization's current tier and limits in the Claude Console, then add up the expected traffic from all three teams and compare the total against those limits. Scheduling the heavy analytics job with that total in mind is one way to stay within them.